A data analyst keeps applying for roles without learning where he stands or which abilities he lacks. Braintrust, an AI-powered recruiting platform that uses Claude, addresses job seekers in his position as well as employers. According to Anthropic's case study of Braintrust, the Claude-powered platform gives job seekers two things: personalized job recommendations and insights into their standing as candidates. The case study calls this transparency and describes what it allows. Talent can identify skill gaps and connect with mentors to enhance their qualifications. For the analyst, the sequence would be to look at the recommended jobs, see how he stands as a candidate, spot what is missing, and then connect with a mentor to strengthen his qualifications.